Regenerating an organization webhook's signing secret is not only a step for first creation. It has to be repeated each time Terraform performs a replacement, because a replacement creates a new endpoint and that endpoint comes with a new secret. The rule covers the Anthropic Terraform provider's resource for organization-owned webhook endpoints, `anthropic_beta_organization_webhook`.